**Whose telemetry setting wins in a self-hosted environment?**

An operator who switches telemetry off might wonder whether server-provided environment variables can switch it back on. In Claude Code self-hosted environments, a public beta for Team and Enterprise plans, the operator's value wins. By default, session children report operational telemetry to Anthropic, and the place to change that is the process environment of the self-hosted runner, which runs cloud sessions on your hosts. That runner first applies the server's variables and then asserts the operator's telemetry variables again.